**Q: Every five minutes is more polling than my inbox needs. Is that interval fixed in the Accounting Email Listener from claude-agent-sdk-demos?**

Five minutes is only the default for continuous mode, the mode where the email-agent demo's Python listener keeps running and rechecks Gmail for accounting emails. The interval comes from the `check_interval_minutes` argument passed to `run_continuous` in `accounting_email_listener.py`. To check every 10 minutes, edit the call so it reads:

```python
listener.run_continuous(check_interval_minutes=10)  # Check every 10 minutes
```

The value is the number of minutes between checks.